A module that executes before the Zoom Video SDK script arrives finds no `WebVideoSDK` global. One way around this is to test `typeof WebVideoSDK !== 'undefined'` every 100 ms and give up with the error "SDK failed to load" after a timeout that defaults to 10000 ms. The Zoom plugin's web troubleshooting guide packages that polling as `waitForSDK(timeout = 10000)`, a function returning a promise, which the app awaits before reading the SDK:

```javascript
await waitForSDK();
const ZoomVideo = WebVideoSDK.default;
```